**Tools override: what it does to approval settings**

The tools override lets a session use its own tool definitions in place of the agent's. In Claude Managed Agents on Amazon Bedrock, a beta, the override replaces the agent's tools, so approval settings made on the agent's toolsets don't govern that session. If a person has to approve calls, the override needs `{"type": "always_ask"}` in the toolset's `default_config.permission_policy` and on each `configs` entry that names some other policy, exactly as the agent itself does.